**`CMA_SANDBOX_WORKSPACE_KEEP` and `dispatcher.retentionDays` after a restore**

`CMA_SANDBOX_WORKSPACE_KEEP` (in `.env`, for Docker Compose) and `dispatcher.retentionDays` (in each sandbox values file, for Kubernetes) must be `0` before sandboxes start after a self-hosted Claude Managed Agents database restore. Otherwise, idle sessions can lose `/workspace` at the start. Note your usual value, if you set one, then set `0` in the files of the release that you're starting, even if they lack the line:

```
CMA_SANDBOX_WORKSPACE_KEEP=0
```

Exporting the variable in a terminal overrides `.env`. In that case, note the exported value instead and unset it in the terminal that you use.